Kwame leads IT at an architecture practice and has to decide how much of each conversation the firm's Bedrock filters should look at: only the newest prompt, everything staff typed, or Claude's replies as well.

In the Claude apps gateway, that choice is `input_tagging`, a key in a Bedrock upstream's `guardrail` block (Claude Code v2.1.316 or later on the gateway server). It sets where the gateway adds the input tags an Amazon Bedrock guardrail's prompt attacks filter needs:

| Value | Tagged text |
| - | - |
| `last_message` | `user` messages since Claude's last reply |
| `user_messages` | `user` messages |
| `all_messages` | `user` and `assistant` messages |
| `all_messages_and_system` | The system prompt and every message, including mid-conversation system messages |

Kwame must use one value on every `bedrock` upstream and restart the gateway. He should test first, since Amazon Bedrock's documentation says filters stop evaluating untagged content once tags are present.